An IAM check by Google Cloud, then a browser redirect to `platform.claude.com` with you signed in to the new Anthropic organization: this is what step 4 of setting up Claude Models on Google Cloud (Anthropic managed) does. The control that starts it is **Open Claude Console** on the Claude page, and that label appears once the organization is active. While an existing organization's details form is still waiting for an administrator to complete it, the label reads **Finish Setup**.